**What string formats are legal when granting write access to repos in a Claude Tag Bundle? A full list would help my validator.**

Four forms are accepted in the write access list, `repositories` (`Repositories` in C# and Go):

| Form | Meaning |
| --- | --- |
| `owner/repo` | One repository on github.com |
| `owner/*` | Every repository that the GitHub App reaches in `owner` |
| `host/owner/repo` | One repository on a GitHub Enterprise host |
| `host/owner/*` | The wildcard form on a GitHub Enterprise host |

Here `owner` is a GitHub organization, and `host` is a GitHub Enterprise host. Have your validator reject `github.com` as a host: write `acme/api`, not `github.com/acme/api`. The list also can't hold both `owner/*` and a repository of that same owner. This applies to the Claude Tag API, a beta for Claude Enterprise organizations only.